**Why model selection comes last in Claude API cost work**

Claude API spend is best measured as cost per completed task. Among the ways to lower it, choosing a different model is deliberately tried last. The model sets the ceiling on how intelligent the system can be, so every lever that leaves that ceiling alone gets its turn first. When a project has no eval (a repeatable test set that scores outputs), swapping models is the riskiest change available.

One exception exists. A project that has an eval and is hillclimbing against it, one change at a time, can explore model and effort together early. The eval is able to reveal a case that is otherwise invisible: a stronger model at a lower effort setting being the cheaper combination.

Such cases are hard to guess because per-token price lists do not predict how models rank on cost per task. Anthropic measured one coding subset where a model with double the token prices of the tier beneath it was run at `low` effort. It matched the lower model, running at its default effort, and cost only about 7% more per solved task. Candidates therefore need pricing on your own traffic, and the larger model at reduced effort belongs on the candidate list.

The first model change to examine may point upward. When the workload uses a model that is one or two generations behind the current model in its tier, look at upgrading before stepping down. Changing the model string can be the cheapest lever, and in Anthropic's published runs the least expensive upgrade was often the newer model at a lower effort level. The saving has to be confirmed by measurement on the workload itself.